To reach retained data in a customer-held Enterprise Frontier Safeguards (EFS) bucket on Amazon S3, a caller must pass several trust checks before `sts:AssumeRole` succeeds. It has to be an Anthropic role matching `anthropic-storage-broker-*`, belong to Anthropic's AWS organization (`aws:PrincipalOrgID`), present the setup's `sts:ExternalId`, and carry a permitted `sts:SourceIdentity`, such as `anthropic-efs-read` for the read role. `sts:SetSourceIdentity` is limited to those permitted identities too. These checks guard five Terraform-created roles named `anthropic-efs-<role_digest>-<role>`, ending in `ingest`, `read`, `maintenance`, `media-erasure` or `verify`.